Searching Claude's replies for phrases like "I ran the numbers" is how a payroll-questions bot currently guesses whether any code was run. The guess is unreliable, and the developer wants a dependable figure for an internal dashboard.

The Claude API reports use of the code execution tool in the response itself. Inside the `usage` object, alongside `input_tokens` and `output_tokens`, a `server_tool_use` object holds a field named `code_execution_requests`:

```json
{
  "usage": {
    "input_tokens": 105,
    "output_tokens": 239,
    "server_tool_use": {
      "code_execution_requests": 1
    }
  }
}
```

This response shows 105 input tokens, 239 output tokens and one code execution request. The bot can drop its phrase matching, read `usage.server_tool_use.code_execution_requests` from each response, and log it with the two token counts.